An operating partner must brief a portfolio company's management on the months after the purchase. He wants three things together: how earnings get from today's level to the target, what happens in the first hundred days, and which measures to track.

The value-creation command in the private-equity plugin of Anthropic's financial-services repository asks Claude for that set. Its instruction reads:

```
Load the `value-creation-plan` skill and structure a value creation roadmap with EBITDA bridge, 100-day plan, and KPI dashboard.
```

Claude is told first to load the skill named `value-creation-plan`, and then to organize a roadmap with three parts. The EBITDA bridge concerns earnings before interest, taxes, depreciation and amortization, the 100-day plan covers the opening period, and the KPI dashboard holds key performance indicators. According to the repository's README, such work is a draft for review by a qualified professional and is not investment advice.